Twelve bytes at the start and sixteen at the end frame the encrypted context header that Zoom sends to a Zoom App. After base64 decoding of `X-Zoom-App-Context`, the first 12 bytes are the IV, the last 16 are the auth tag, and everything between is ciphertext. The key is the SHA-256 hash of the app's client secret, and the cipher is `aes-256-gcm`:

```javascript
const decipher = crypto.createDecipheriv('aes-256-gcm', key, iv);
decipher.setAuthTag(tag);
```

The decrypted bytes are parsed as JSON. The partner-built Zoom plugin in Anthropic's knowledge-work-plugins repository implements this in a Node.js sample named `decryptContext`.